Slack members with a connected Claude account can keep messaging Claude Tag directly even after an admin switches off channel responses. Whether DMs are permitted is decided by the **Allow direct messages** toggle, so that is the control an Owner uses to stop them. The switch on the **Slack** page that leaves these DMs untouched is **Respond in all channels**, or **Respond in channels** where the page shows that label instead.